`filesystem.disabled: true` in inline `settings` lost its effect in one case with version 0.3.346 of the Claude Agent SDK for TypeScript. When the `sandbox` option lists any `credentials.files`, the inline value no longer applies. An app that has such entries and still wants the value must set `filesystem.disabled: true` in the `sandbox` option itself.